**Q: I'm debugging an MCP server and used to read the whole elicitation request in Claude Code's MCP logs. Now the values are gone. Where did they go?**

They are no longer written there. Claude Code 2.1.327 (November 17, 2026) changed MCP (Model Context Protocol) server logs to record only the mode, action, and field names of elicitation requests and hook answers, rather than their full contents. For debugging, the logs still tell you which mode was used, what action was taken and which fields were involved. The same treatment applies to hook answers, so expect their full contents to be missing from these logs as well.